# Which Command Recovers Access in Claude Code: `/login`, `/mcp` or `claude`

Many Claude Code sign-in messages are resolved by one of three commands. This comparison groups them by command.

| Command | Message | What to do |
| :- | :- | :- |
| `/login` | `Cloud gateway session expired — run /login to reconnect.` | Run it to reconnect. |
| `/login` | `Your organization requires an API key. Create one, or ask your admin.` | Choose **Create an API key** from the Console sign-in options. |
| `/login` | `Anthropic profile login expired · Run /login to use your claude.ai account instead, or re-authenticate the profile` | Switch to claude.ai, or re-authenticate the profile. |
| `/mcp` | `MCP server "<name>" needs you to sign in again (run /mcp to re-authenticate)` | Sign in to that server again. |
| `/mcp` | `MCP server "<name>" needs additional permissions (scope: "<scope>") — run /mcp to re-authenticate` | Re-authenticate for the extra scope. |
| `claude` | `[ACTION REQUIRED] We've updated our Consumer Terms and Privacy Policy` | Run it if the message names it. |

A few qualifications apply. Not every expired Anthropic profile message offers `/login`: `Anthropic profile login expired · Re-authenticate your Anthropic profile` names only re-authentication of the profile, while `Login expired · Run /login to sign in again, or re-authenticate your Anthropic profile` allows either route.

The terms notice can also read `[ACTION REQUIRED] An update to our Consumer Terms and Privacy Policy has taken effect`. Either wording may name a link instead of `claude`, in which case you open the link. A named account means signing in to claude.ai as that account.

Two further gateway messages, `Gateway refused the request` and `Cloud gateway <url> no longer accepts this session`, are authentication errors whose text names no command.